**Q: New to MCP here. There's a `message` field in progress notifications. What's it for, and do I have to fill it in?**

You don't have to. In Model Context Protocol (MCP) version 2026-07-28, `message` is an optional value in the `params` of a `notifications/progress` notification, sent alongside `progressToken`, `progress` and the optional `total`.

When your server does include it, the field SHOULD provide relevant progress information that a human can read. Write it as a short description of what the operation is doing, in the style of `"message": "Reticulating splines..."`. The numeric state belongs in `progress` and `total`, while `message` gives a person words to go with those numbers.